"Which of these stocks is dragging us down, and which look expensive?" A portfolio manager expects that question at a quarterly meeting, and an overall return figure cannot answer it. Position-level analysis in the Analyze phase of Claude's portfolio performance review workflow examines the holdings one by one. After retrieving data through an enabled integration such as FactSet, which may require its own subscription or API key, she prompts Claude:

```
Rank holdings by YTD performance and identify any laggards. Calculate which positions have beaten or missed earnings expectations in the last quarter. Assess relative valuation by comparing each stock's forward P/E to its 5-year average.
```

The prompt asks for three things: a year-to-date ranking with the laggards identified, last quarter's earnings beats and misses, and each stock's forward price-to-earnings ratio set against its own 5-year average.